"I added the beta flag, so is that everything?" asks the volunteer who maintains a community theatre's rehearsal-scheduling chat. She wants Claude's months-long conversation with the stage manager to be condensed automatically.

The flag is half of the setup. Compaction, the Claude API's beta feature that summarizes earlier context server-side, is requested as an edit inside the `context_management` parameter, and that edit is sent along with the flag. With the TypeScript SDK:

```typescript
const response = await client.beta.messages.create({
  betas: ["compact-2026-01-12"],
  model: "claude-opus-5-6",
  max_tokens: 16000,
  messages,
  context_management: {
    edits: [{ type: "compact_20260112" }],
  },
});
```

The two strings are spelled differently: the flag `compact-2026-01-12` uses hyphens, while the edit type `compact_20260112` has one underscore and an unbroken date. Compaction works on Fable / Mythos 5/5.1/5.2, Opus 4.6+ and Sonnet 4.6+, and the `compaction` block that it returns must be passed back on subsequent requests.